# Worked Example: Reading the Course Chatbot as a Server Author

Dana maintains a service and wants to distribute it to other developers. That goal points to building a Model Context Protocol (MCP) server, the side of MCP that provides tools for a client to connect to. To prepare, she works through the CLI chatbot project in the Claude Academy course "Claude with Amazon Bedrock" and sorts what she finds.

**Step 1: locate the server's job.** The project's MCP server implements two core tools, one that reads a document's contents and one that updates them. These are what let Claude read and edit documents in the chatbot. Dana studies this part most closely, because it is the side she will write.

**Step 2: note the simplification in storage.** The tools work on fake documents: PDFs, spreadsheets, text files and markdown files. None of them is stored on disk. The project keeps the whole collection in memory so that it stays simple and centered on MCP concepts. Dana records this as a choice made for the exercise.

**Step 3: explain why a client is there too.** The same codebase also contains an MCP client. Both components are present only for teaching, so a learner can see how a client and a server interact. Real-world projects typically implement just one of the two.

**Result.** Dana's plan has one deliverable, an MCP server that distributes her service to other developers. The course's client helped her understand the other end of the connection, and she leaves it out of her own project.